**We're a brand-new MCP group with nobody signed up yet. What do I put under membership in the charter?**

Nothing: leave the section out. The charter template in SEP-2149 (MCP Group Governance and Charter Template, created 2025-01-15, status Final) has the Membership section list the group's current members and their participation levels, if any, and it is omitted when no members exist yet. Once people have joined, that is where they are listed.

You don't have to define tiers or criteria for joining either. Participation tiers and membership criteria are set in the SEP's governance rules (Section 1.3), which apply to Working Groups and Interest Groups automatically.